Alex Devkar, SVP of Engineering and Analytics at Carvana, described the cost of the company's two homegrown Slack bots in Anthropic's case study on Claude Tag. "Our internal tools demonstrated what was possible," he said, "but maintaining them required time and resources that could be better spent running the business." A small team had to babysit the bots on top of its real work. Connecting the bots to additional services while preserving team-specific permissions would have required significant additional work.